A Skill's description is the `description` value in the YAML frontmatter of `SKILL.md`, the main file of an Agent Skill for Claude. Before sharing a Skill, the author should check this text against two quality points. First, it should be specific and include key terms. Second, it should cover both what the Skill does and when to use it. A description that explains the capability but omits the occasions for using it meets only half of the second point.